The `data/` directory of the retail example in anthropics/commerce-agents holds its fixtures. The storefront is fed by `catalog.json`, `users.json`, `orders.json`, `policies.json` and `memory-seed.json`. The merchant portal is fed by `merchant_metrics.json`, `merchant_inventory.json`, `merchant_campaigns.json` and `merchant_messages.json`. Four sample products have options; the catalog authors their variants compactly and `demo_common` derives the rest, as `docs/backends.md` describes.